Claude Fable 5.2 defaults to `high` for the effort parameter on the Claude API, and it is alone in that among the four latest Claude models. The default for Claude Opus 5.6, Claude Sonnet 5.6 and Claude Haiku 5.5 is `medium`. Effort is the parameter that steers adaptive thinking, in which the model decides how much to think. A request that should run at any level other than the model's default has to set effort explicitly.